Curious about how a neighboring division set its usage limits, Hannah typed that division's organization name into the assistant in her Claude for Government admin portal. She administers only her own organization and hoped that naming the other one would let her borrow its setup.

It won't work. In Ask Claude, the panel where administrators ask Claude about Claude for Government and their deployment, a question can't point Claude at an organization that the asking administrator doesn't administer. It also can't point Claude at another tenant. These limits apply to every question.

Hannah can still ask about the organization she has open, whose name and saved settings Claude is given each time. A tenant administrator has wider reach, since Claude can read data for any of that administrator's organizations, but another tenant stays out of reach for them too.